**Decision guide: which Canopy endpoint fits the task**

This guide covers issue, sprint, board and search calls in the API of Canopy, a JIRA-like project management app. The routes come from `shared/src/endpoints.ts` as specified in `prompts/canopy/BUILD_PLAN.md`, in the archived `anthropics/riv2025-long-horizon-coding-agent-demo` repository built for the AWS re:Invent 2025 demo. Schema names refer to the Zod schemas in the plan's shared package.

**To add an issue or browse a project's issues,** start from the project. `createIssue` is a POST and `listIssues` is a GET, both at `/projects/:id/issues`. The list call takes `PaginationSchema` as its query.

**When a single issue's id is known,** use `/issues/:id`. A GET is `getIssue`, a PUT is `updateIssue` and a DELETE is `deleteIssue`.

**After a deletion,** expect a success flag and not the deleted record. Both `deleteIssue` and `deleteProject` declare the same inline response:

```typescript
deleteIssue: { method: 'DELETE', path: '/issues/:id', response: z.object({ success: z.boolean() }) },
```

**For sprint planning,** three endpoints exist. `createSprint` (POST) and `listSprints` (GET) share the path `/projects/:id/sprints`, and `updateSprint` is a PUT to `/sprints/:id`.

**For the Kanban board,** there are two. `getBoard` reads it with GET `/projects/:id/board`, where the path segment is singular. `updateBoard` changes it with PUT `/boards/:id`, where the segment is plural, and the body follows `UpdateBoardSchema`.

**To look something up by search,** call `search`, a GET to `/search`. It takes `SearchQuerySchema` as its query and returns `SearchResultSchema`, which carries arrays of issues and projects along with a total.